**Doesn't a normal user message wipe earlier thinking and the cache?**

*I remember that with thinking enabled, a plain text follow-up strips old reasoning and invalidates the prompt cache. We just moved to Claude Sonnet 4.6. Should I still plan around that?*

Not on that model. Claude Sonnet 4.6 preserves thinking blocks (Claude's reasoning from earlier turns) by default, even when you add user content that isn't a tool result. The blocks stay in context and remain part of the cached prefix, so the cache stays valid.

On the Claude API, this default covers Claude Opus 4.5 and later Opus models, Claude Sonnet 4.6 and later Sonnet models, Claude Haiku 5.5, and every Claude Fable and Claude Mythos model. The stripping you remember applies to models outside that group.